Whether a portfolio company's results are accelerating, decelerating or stable is a question Claude is instructed to address once the user supplies more than one period of data. The same condition brings two further tasks: charting revenue, EBITDA and cash over time, and making a comparison with the underwriting case. All three belong to Step 4, Trend Analysis, of the portfolio-monitoring skill in anthropics/financial-services.